**Opting out of the combined chat and Claude Cowork experience**

A Claude Enterprise admin who does not want chat and Claude Cowork brought together has two ways to opt out. One is to switch the combined experience off across the entire organization, and the other is to switch it off for a role. The setting involved is unified Claude, which Anthropic made the default for eligible existing Enterprise organizations where admins had not yet enabled or disabled it.